**Q: In Slack channels, whose account is Claude actually acting as, and who sets it up: old app versus Claude Tag?**

The earlier Claude in Slack (Legacy) acted as the individual. Each user linked their own claude.ai account and set it up individually, and Claude answered as that person using their connectors.

Claude Tag (New) acts as itself. It has one agent identity for the team, with org-level service credentials, and an Owner sets it up once. An admin sets what Claude can reach in each channel, so access no longer comes from whoever happens to ask. This shared identity covers channels. One-to-one direct messages continue to run on the user's own claude.ai account.